# Why Claude for Legal puts a trust layer in front of community skills

A skill, in Anthropic's Claude for Legal repository (anthropics/claude-for-legal), is a package of domain expertise and step-by-step method that Claude draws on. Anthropic is not the only author of legal skills. The repository's README reports that registries such as LegalOps Consulting's `lpm-skills` and Lawvable already list dozens written by the community, and that nobody certifies them.

The README states the risk in terms of access. A lawyer who installs a random skill from GitHub is installing code, and that code runs with access to the lawyer's matter files, research connectors and practice profile, the plain-English `CLAUDE.md` file that describes a team's playbook, escalation rules and house style.

The `legal-builder-hub` plugin is the repository's response. It handles discovery and installation of community skills and surrounds both with checks: watched registries, a QA framework invoked as `/legal-builder-hub:skills-qa`, SHA-pinned updates, and a mandatory trust check before anything lands in the user's environment.

Every install triggers a security review with three parts: a hidden-content scan, injection detection and a structural trust check. The scan is repeated when a skill is updated, so that, in the README's words, "a skill that was clean at v1.0 and poisoned at v1.1 gets caught." An auditable install log records what is installed, where it came from, its license and its review verdict.

Sources are controlled by an allowlist, a gate that covers registries, publishers, connectors and licenses. It is restrictive by default, and permissive mode has to be chosen explicitly. A non-lawyer is routed to their attorney contact and is not given an "install anyway" button.